**Q: What's the crate name for Anthropic's Microsoft Foundry support in Rust? I expected a standalone one.**

You won't install a standalone crate. Support for Claude in Microsoft Foundry is a Cargo feature named `foundry` on the `anthropic` crate, and you turn it on when adding the dependency. The Rust setup also adds `tokio` with two features of its own, `macros` and `rt-multi-thread`:

```bash
cargo add anthropic --features foundry
cargo add tokio --features macros,rt-multi-thread
```

Run both commands. If you plan to authenticate with Microsoft Entra ID, a third one brings in the Azure Identity library and `anyhow`:

```bash
cargo add anyhow azure_core azure_identity
```